Which model can rebuild an agent's messy memory? A solo developer of a home-brewing companion on Claude Managed Agents asks this while writing a config check that rejects bad model choices before a cleanup job is submitted.

The job is a dream, a research preview feature on the Claude API in which Claude reads a memory store and past sessions and outputs a reorganized store. Her allow-list needs these thirteen models:

- **Fable:** Claude Fable 5.2, 5.1 and 5 (`claude-fable-5-2`, `claude-fable-5-1`, `claude-fable-5`)
- **Opus:** Claude Opus 5.6, 5.5, 5, 4.8 and 4.7 (`claude-opus-5-6`, `claude-opus-5-5`, `claude-opus-5`, `claude-opus-4-8`, `claude-opus-4-7`)
- **Sonnet:** Claude Sonnet 5.6, 5.5, 5 and 4.6 (`claude-sonnet-5-6`, `claude-sonnet-5-5`, `claude-sonnet-5`, `claude-sonnet-4-6`)
- **Haiku:** Claude Haiku 5.5 (`claude-haiku-5-5`)

The chosen ID goes in the `model` argument of `client.beta.dreams.create` in the Python SDK.